Thinking blocks written by Claude Fable 5.2 can be dropped by the API because of a change of model or of account. On a model change, caused by a router switch, a client-side retry or a classifier refusal fallback, the API removes blocks the new model can't read; the request succeeds and the dropped input tokens aren't billed. On an account change, it removes blocks that another account produced. Replay a stored conversation through the account that created it, or through an account linked to that one.